Feature flags govern nearly everything at a sleep clinic software company, so a developer drafts the rollout of Anthropic's healthcare configuration the usual way: staging first, a small slice of production next, and a kill switch.

HIPAA readiness on Claude Models on Google Cloud (Anthropic managed) allows neither a gradual rollout nor a kill switch. It applies to the whole organization, and after it is enabled no administrator can disable it. The checking has to happen in advance. Compare the Claude features the product uses against the feature eligibility table, and read what HIPAA readiness does not cover. The HIPAA Implementation Guide at `trust.anthropic.com/resources` lists the requirements, the covered features, and the points to confirm with the Anthropic account representative. Enabling it in the Claude Console also takes active negotiated pricing, an organization without zero data retention, and `roles/claude.admin`.